An astronomy club's app handles two kinds of request: a quick "what is that bright star?" and a full observing plan for a night. The developer wants light reasoning for the first and deep reasoning for the second, and tries a token cap on reasoning, then an off switch. Claude Sonnet 5.6 answers both attempts with a 400.

On Claude Opus 5.6, Claude Sonnet 5.6 and Claude Opus 5.5, thinking cannot be turned off, so `{ type: "disabled" }` is refused, and so is a thinking budget. The control for depth in the Claude API is `output_config.effort`. In the TypeScript SDK, shown here on Claude Opus 5.6:

```typescript
const response = await client.messages.create({
  model: "claude-opus-5-6",
  max_tokens: 16000,
  output_config: { effort: "low" },
  messages: [{ role: "user", content: "Which planet has the brightest rings?" }],
});
```

The observing plan can use `high`, `xhigh` or `max`.